**Aren't Amazon Bedrock and Claude Platform on AWS interchangeable? Both are AWS, so I expected the same multiagent features in Claude Managed Agents.**

They differ for this feature. Claude Platform on AWS offers multiagent orchestration in beta for all models, as do the Claude API and Claude Models on Google Cloud (Anthropic managed).

Amazon Bedrock has it in beta as well, with a restriction: `coordinator` is the only type that the agent's `multiagent` block accepts there. The `multiagent_20261001` type isn't available on Bedrock, and neither are advisor models, which an agent consults mid-turn for guidance. Because a `coordinator` agent can't start workflow runs or define subagents itself, a Bedrock agent delegates to the subagents that you list. A design that depends on an advisor or on `multiagent_20261001` belongs on one of the other three platforms.